"Control," as defined in Anthropic's Contributor License Agreement (CLA) v2.2 for Claude for Financial Advisors, has three alternative meanings. The first is the power, direct or indirect, to cause the direction or management of an entity, whether by contract or otherwise. The second is ownership of fifty percent (50%) or more of the outstanding shares. The third is beneficial ownership of the entity. The term decides which legal entities count as a single Contributor.